# Code Review: A Claude Code Script With Structured Output

A teammate submitted this script, which loads MCP servers and asks Claude Code for JSON:

```bash
claude "List the open tickets" \
  --json-schema '{"type":"object","properties":{"due":{"type":"string","format":"date"}}}' \
  --max-budget-usd 5.00 \
  --mcp-config ./mcp.json
```

**Blocking: add `-p`.** Both `--json-schema` and `--max-budget-usd` are print mode only. As written, the command starts an interactive session with an initial prompt. The first line should read `claude -p "List the open tickets" \`.

**Don't rely on `format`.** `--json-schema` returns validated JSON matching the schema after the agent completes its workflow, but Claude Code treats the `format` keyword as an annotation and does not validate it client-side. Check `due` in your own code. An invalid schema makes Claude Code exit with an error, so the script should handle that failure.

**Treat 5.00 as a stopping point, not a guarantee.** The run stops once estimated API spend, subagents included, reaches the amount. That figure is a client-side estimate that can differ from the bill, and spend can pass the cap. Leave headroom below your real limit.

**`--mcp-config` is used correctly.** It loads MCP servers from JSON files or JSON strings, space-separated when there are several.

**Allow for startup time.** With `-p` added, Claude Code v2.1.221 or later waits for still-pending servers to connect before the first turn, up to the `MCP_TIMEOUT` startup timeout, which is 30 seconds by default. A server with a cached tool list skips the wait, and a shorter wait applies in a self-hosted environment.